**Polling fallback for the Zoom Video SDK Web command channel: what does it look like?**

The Zoom plugin's Web command channel guide, in Anthropic's knowledge-work-plugins repository, gives this example for cases where messages don't arrive between different SDK platforms:

```javascript
const pollTimer = setInterval(async () => {
    const res = await fetch(`/api/status/${sessionName}`);
    const data = await res.json();
    if (data.ready) {
        clearInterval(pollTimer);
        handleData(data);
    }
}, 3000);
```

Every 3000 ms, the `setInterval` callback fetches the sample server status endpoint `/api/status/${sessionName}` and parses the response as JSON. Once `data.ready` is set, `clearInterval(pollTimer)` stops the polling, and the data is passed to `handleData(data)`. Until then, the timer keeps running and requests the endpoint again on each interval.